Before reviewing a colleague's first extension for Claude Code, a tech lead wants to know the handful of ideas that govern how such packages are put together. The plugin-structure skill in Anthropic's claude-plugins-official repository says that Claude Code plugins follow a standardized directory structure with automatic component discovery, and it names five key concepts. The first is a conventional directory layout, which allows automatic discovery. The second is manifest-driven configuration, with the manifest kept in `.claude-plugin/plugin.json`. The third is component-based organization into commands, agents, skills and hooks. The fourth is portable path references written with `${CLAUDE_PLUGIN_ROOT}`, and the fifth is the distinction between explicit and auto-discovered component loading. The skill states that understanding this structure enables well-organized, maintainable plugins, so the lead can check the colleague's work against each of the five in turn.